Compared with its server-side counterpart, client-side fallback (beta) costs an extra request. In client-side fallback the Claude SDK itself resends a refused request to another model, so getting an answer takes two requests. Server-side fallback, in which the Claude API does the retry, gets there in one, and it is the option to use whenever it's available. The client-side version serves developers who call Claude through an SDK on a model or platform for which the API can't retry.